**How users hear about a scheduled run, and why it can be silent**

Four events in a scheduled task's run are reported to the user of Claude Desktop on third-party (3P): completion, failure, a wait for the user, and an inability to start. Silence doesn't always mean that the task didn't run. A recurring task may have found nothing new, in which case Claude can finish quietly, or the user may have switched the alerts off. The alerts are delivered as desktop notifications.